For months, a marketing lead named Jonas has asked his copywriters to paste their best Claude chats into a shared document each Friday, so the agency keeps a copy of its own. Half of them forget, and the document is a mess.

The agency is on a Claude Team plan, so it does not have to rely on that ritual alone. With Claude for Work (Team or Enterprise plan), the customer organization may access and export the data its Users submit, and conversation history is one example of such data. This follows from the agency being the Controller, the party in control of that data under Anthropic's Commercial Terms of Service. Jonas's step is to raise the export with the agency's administrators. The copywriters should also understand the other side of it: their employer may access what they submit through this account.